**I assumed Claude Code only edits files and leaves all the git work to me. Is that right?**

No. Claude Code, Anthropic's agentic coding tool, works with git directly. It can stage your changes, write commit messages, create branches, and open pull requests. A request like this one is enough to get a commit:

```bash
claude "commit my changes with a descriptive message"
```

It also fits into continuous integration (CI). If you want code review or issue triage to happen automatically, you can run Claude Code through GitHub Actions or through GitLab CI/CD.